**Worked example: one conversation, two Claude models**

A developer builds an analysis assistant on the Claude API with `claude-fable-5-2` and adaptive thinking. Thinking is the work Claude does before answering, and adaptive thinking lets Claude determine per request whether to do it.

**Early turns.** Because the choice is made request by request, the developer's code accepts turns with thinking and turns with none. After effort is set to `high`, thinking shows up nearly every time. That matches Claude Fable 5.2, which thinks before almost every reply at `high` effort and higher. Effort sets the tokens spent on the entire response.

**Reading the blocks.** The developer looks for a `display` value that reveals the raw thinking and finds that none does. For that uncommon need, the route is Anthropic sales (sales@anthropic.com).

**Choosing a second model.** The developer wants to move later turns elsewhere. Besides `claude-fable-5-2`, thinking is supported by:

- claude-fable-5-1 and claude-fable-5
- claude-mythos-5-2, claude-mythos-5-1, claude-mythos-5 and claude-mythos-preview
- claude-sonnet-5-6, claude-sonnet-5-5, claude-sonnet-5 and claude-sonnet-4-6
- claude-haiku-5-5 and claude-haiku-4-5-20251001
- claude-opus-5-6, claude-opus-5-5, claude-opus-5, claude-opus-4-8, claude-opus-4-7, claude-opus-4-6 and claude-opus-4-5-20251101

**Making the switch.** The developer picks `claude-sonnet-5-6` and forwards the history with its thinking blocks exactly as received. Sending blocks unchanged is the rule for another model and for another platform alike. Any block the new model is unable to read is dropped by the API and is not billed.